**Pre-launch checklist: history handling for a support bot on Claude Mythos 5.1**

Work through these items before shipping a multi-turn integration with the Claude API. Claude Mythos 5.1 has preserved thinking: a `thinking` block stays usable only while the `system` prompt, `tools` and earlier messages match what produced it.

- [ ] **The compaction shape is classified correctly.** A bot that summarizes its last N turns and throws the rest away is doing simple compaction (one summary message plus the new user turn). The label holds only if no content older than the summary is replayed verbatim.
- [ ] **A kept tail is stripped reproducibly.** Where client-side compaction retains recent turns, the rule is that each assistant turn older than the compaction boundary is sent without thinking, computed from the stored compacted transcript. Test it by restarting the process and comparing request bytes.
- [ ] **A marker exists if the store keeps thinking.** A harness that rebuilds transcripts from a store still holding the blocks needs a recorded marker, or the rebuilt history will differ.
- [ ] **The summarizing model is known.** Threshold compaction uses the model in the request. On-demand compaction (beta) can name another supported model, yet thinking in kept turns survives only if all compaction requests since it was produced used a model with preserved thinking.
- [ ] **Tool changes have a plan.** List the cases in which the bot gains a tool mid-session, redefines a tool under the same name, or uses a connector that re-lists. The `inline-tools-2026-09-15` beta gives these an append-only form, so nothing already sent is altered. Confirm that the target platform offers it.